**Giving Claude more information after a tool fails**

A Claude Code hook can put an explanation next to a tool error so that Claude reads both. The handler for the `PostToolUseFailure` event does this by returning JSON shaped like this:

```json
{"hookSpecificOutput": {"hookEventName": "PostToolUseFailure", "additionalContext": "Additional information about the failure for Claude"}}
```

The JSON output fields shared by all hooks remain usable in the response. The string that lands in Claude's context beside the error is the one in `additionalContext`.